While tidying a museum audio-guide backend, a Python developer notices that no request says whether Claude may call functions. One endpoint only rewrites exhibit captions and sends no tools. Another sends a `lookup_artwork` tool. She wonders what setting each one is running under.

In the Claude Messages API that setting is `tool_choice`, and when it is omitted, its default follows from the request. A request that provides no tools defaults to `none`, under which Claude can't call tools, so the caption endpoint runs that way. A request that provides tools defaults to `auto`, under which Claude determines whether to call one, so the artwork endpoint can return either a lookup call or a plain answer.

Adding this argument to the artwork endpoint's `client.messages.create` call only spells out what already applies:

```python
tool_choice={"type": "auto"},
```